Atlassian honors tokens with scopes at just one place, the `api.atlassian.com` gateway, and not at an individual site's hostname. Service account tokens fall under the same rule. For a Claude Tag admin, the consequence is that neither a scoped token nor a service account token can be used with the connector that talks to the site directly. Leave scopes off when creating the API token for the **Jira & Confluence** entry.